A student submitting his first guide to Anthropic's anthropics/claude-cookbooks repository worries that review feedback will arrive as one long list, leaving him to guess which remarks are optional. The repository's `notebook-review` command, which has Claude review Jupyter notebooks and Python scripts, asks for feedback that is already sorted. In `.claude/commands/notebook-review.md`, the instruction reads:

```markdown
Provide a clear summary with:
- ✅ What looks good
- ⚠️ Suggestions for improvement
- ❌ Critical issues that must be fixed
```

Each of the three categories has its own symbol. The ✅ group records the parts of his notebook that look good. Under ⚠️, Claude is to put suggestions for making the work better. The ❌ group is for critical issues, and it is the one category whose items the command says must be fixed, so the student can tell required changes from suggestions.